**`CLAUDE_CODE_DISABLE_1M_CONTEXT` in Claude Code**

`CLAUDE_CODE_DISABLE_1M_CONTEXT` is an environment variable that disables 1M context window support in Claude Code. It was added in version 2.1.50, released February 20, 2026. A related change shipped in that version: Opus 4.6 in fast mode came to include the full 1M context window.